Writing samples submitted to capture a person's voice stay private, according to the marketplace listing of the plugin that collects them. Those samples are the few real pieces of writing from which a portable profile is built so that Claude can write like the user. The plugin making this privacy statement is Idiolect.